**Need names of people whose usage is untagged. Filter syntax for "no value"?**

Drop the tag from the grouping, group by `actor` instead, and add a `claude_apps` filter whose value is empty. Written in a URL, for a tag key of `cost_code`, the filter is:

```
tags[claude_apps][cost_code][]=
```

Nothing follows the equals sign. The Usage and Cost Analytics API report then shows who has usage with no tag value. Use your own tag key where `cost_code` appears and keep `claude_apps` as is. Some cost has no tag value even for members who tag all their work. Reports with chat and session tags are in beta for eligible Claude Enterprise organizations.